**Retrospective: an eval setup that was redone before round 1**

A team preparing to hill-climb a Claude-powered browser agent with `/claude-api hillclimb` (run a fixed eval, read failures, change the app, repeat) reviewed its first setup and found three gaps.

*Reviewers saw only filenames.* The agent worked from computer-use screenshots and wrote plots and other files, yet a case showed just their names. The workflow asks that a human reviewing a case be able to see such content: input images or PDFs, screenshots, generated HTML, SVG or plots, and files that the model wrote. The team added `attachments` entries for all of them.

*The team expected the lite report to draw them.* It does not. Rendering happens in the Transcripts tab of the full viewer, which has prebuilt slots that the runner only fills. The lite report links each trace file (the recorded conversation for one case) and displays no artifacts. Because lite-report users open referenced files directly and the full viewer renders those same files, the team rewrote every `ref` as a path relative to the flow root, in the style of `v2/out/case_3.html`.

*Every case was open to the analyzer.* The analyzer is the step that reads transcripts and proposes changes, and by design it fixes the particular cases in front of it. A score taken from those cases would reflect that tuning. The team split the prompt set so that the reported number would come from transcripts the analyzer never read, and chose the lightest structure that its case count allowed while still giving a held-out number it could trust.